Sizing a progress table for Claude Managed Agents (beta) workflow runs is simple: a name needs room for 64 characters and a description for 256. Those widths hold for runs, the many-piece jobs that an agent starts through dynamic workflows, and for their phases. Longer text is cut by the server at those lengths, under its non-configurable limits on run and phase names and descriptions.